**Code review: deploying the Claude Agent SDK research agent on Vercel Sandbox**

The pull request deploys the Claude Cookbook's Python research agent (Claude Agent SDK, served by `server.py`) as the backend of a web app. The JavaScript launcher under review:

```js
import { Sandbox } from "@vercel/sandbox";

const sbx = await Sandbox.create({ image: "research-agent", ports: [8000] });
await sbx.runCommand({ cmd: "./hosting/entrypoint.sh", args: ["serve"], detached: true });
```

**Launcher: approved.** `Sandbox` comes from `@vercel/sandbox`, the image is `research-agent`, port 8000 is listed in `ports`, and the entrypoint runs with `serve` as an argument and `detached: true`.

**Persistence: needs a change.** Nothing is mounted at `/data`. Every port of this image needs that mount to persist sessions.

**Custom health route: drop it.** The branch adds a new status endpoint for the team's Docker Compose setup. `server.py` already exposes `GET /health`. Point the Compose `healthcheck:` at it; the same route serves Modal health checks and a Kubernetes `livenessProbe`.

**Front end parsing the stream: needs a change.** The web client reads fields straight from the server's events. `server.py` streams raw Claude Agent SDK message types, which is acceptable in a cookbook. For a real API, define a stable wire format, or an SDK version bump may break this client.

**Author's question about Cloudflare Containers.** The same Dockerfile works there. Point `wrangler.toml` at `hosting/Dockerfile` and declare the container class:

```js
export class Agent extends Container { defaultPort = 8000 }
```